**Finding out when a role was made or last changed**

A value such as `"2024-10-30T23:58:27.427722Z"` on a role returned by `GET /v1/organizations/rbac_roles` is a datetime string in RFC 3339 format. The Claude API supplies two of these timestamps per role on this beta endpoint, which Claude Enterprise organizations alone can use. The moment the role came into existence is recorded in `created_at`. The time of its most recent update is recorded in `updated_at`.